Hana manages a pest-control company whose best campaign is getting pricier per lead. Her partner wants to double its budget; she wants a safer way to test whether there is room left.

Anthropic's Small Business plugin offers one in its ad-manager skill's gotchas file. For a saturating campaign, one where spend and cost per result both rise, the "good" example swaps doubling for a capped raise, a watch period and preset thresholds. With sample figures, it says:

```
Raise it 20% at most, to
USD 2,200 a month, and watch cost per lead for two weeks. If it holds under USD 60,
raise again. If it crosses USD 65, the audience is done and new creative beats
new budget.
```

The cap limits exposure while each extra dollar is buying less. The lower threshold permits another raise, and crossing the higher one signals that fresh ads will do more than added spend.